Having Anthropic bill for Claude usage that takes place in a partner's product is what linked billing (beta) provides, and the Claude Marketplace listing for Ramp Router says that the router supports it. The condition is that Anthropic bills the customer's Claude Platform organization directly. Once that organization is linked in Ramp Router, the charges for Claude usage in the router come from Anthropic.